# Lab: answering a three-call search turn in browser use

**Goal.** Build the reply to one batch action, meaning an assistant turn with several member calls, from Claude's browser use tool (`browser_toolset_20260801`) on the Messages API. The model here is `claude-opus-5-5`.

**Input.** The turn holds three `tool_use` blocks, all marked `"toolset_name": "browser"`:

| Order | `name` | `input` |
| --- | --- | --- |
| 1 | `left_click` | `{"target": {"type": "ref", "ref": "ref_3"}}` |
| 2 | `type` | `{"text": "install"}` |
| 3 | `key` | `{"text": "Enter"}` |

**Step 1.** Run the calls in order and write one `tool_result` per call, all inside a single `user` message. A brief acknowledgment is enough, and `toolset_name` is echoed each time:

```json
{
  "type": "tool_result",
  "tool_use_id": "toolu_01D7FLrfh4GYq7yT1ULFeyMV",
  "toolset_name": "browser",
  "content": "Clicked element ref_3."
}
```

**Step 2.** Enter loads a results page, so the `key` result also needs a `browser_state` block giving the tab's new URL. Members other than tab management may carry that block beside their text or image.

**Step 3.** Leave screenshots off the first two results. `claude-opus-5-5` typically finishes a batch with `screenshot`, `read_page` or `get_page_text`, so an image after each call is unnecessary. This batch has no such call, which makes it a good place to save a round trip: add a fresh screenshot or accessibility tree as an extra content block on the `key` result.

**Variation.** Suppose a fourth call, `list_tabs`, closed the batch. A successful `new_tab`, `switch_tab`, `close_tab` or `list_tabs` result is exactly one `browser_state` block with no text or image, so nothing can be added to it. The extra observation goes on the last result that is not a tab-management call, which is still `key`.